On List Plugin Versions (`GET /v1/organizations/plugins/{plugin_id}/versions`), what `organization_id` may hold depends on the key. Unless it is a `read:org_audit` or `read:compliance_org_data` key created for all of a parent organization's linked organizations, a key may pass only its own organization's ID, and any other organization returns a 404. A key with no organization of its own must always pass `organization_id`. The endpoint is part of the Claude Plugins API, available only to Claude Enterprise organizations without HIPAA readiness enabled.